Listings for a secondhand clothing marketplace now get the fabric and fit right, after a `/claude-api hillclimb` run aimed purely at quality. The monthly Claude API bill still bothers the founder, and the developer has started deleting prompt paragraphs at random to see what can go.

The workflow for this is `/claude-api cost-optimize`. A hill-climb starts from the eval's failures, whereas `/claude-api cost-optimize` starts from where the money goes. It uses the eval that already exists to check that quality holds, so savings that damage the listings show up in the score.

It is the next step under a specific condition: the hill-climb's goal was neither cost nor latency, and cost still matters to the app's owner. When that is true, as it is for this marketplace, the hill-climb's final report names the command as the workflow to run next.